Project Artifact is a plugin in the Claude plugin marketplace. It generates a polished project status page organized into tabs and publishes that page as a shareable claude.ai artifact, using the built-in Artifact tool. A published page starts out private by default. The user who made it can then share it with teammates from the claude.ai viewer.